Related resources can join a FHIR search result from either side of a reference. Resources that point to the searched resource are added with `_revinclude`, and resources that are themselves referenced are added with `_include`. The two modifiers are listed together in the pagination reference belonging to the `fhir-developer` skill of Anthropic's Claude for Healthcare plugin, each illustrated with the value `Observation:patient`.

```
_revinclude=Observation:patient
_include=Observation:patient
```